**What shape does chat tag data take in Compliance API responses, and which calls include it?**

Two endpoints of the Claude Compliance API return it: List chats and Get chat messages. Both put a `tags` object on the chat, where each property name is a tag's key and each property value is that tag's current value:

```json
{
  "tags": {
    "cost_code": "CC-4410"
  }
}
```

Tags are labels, such as a cost code, that users set on a claude.ai chat, and the chat must be outside any project. These endpoints are available only to Claude Enterprise organizations, and tags exist only for the Enterprise organizations that are eligible for them. The Claude Help Center article "Track spend by cost code with project tags" explains how to check eligibility.